**`attributes` (Update Federation Rule)**

The `attributes` body parameter of the Claude API's Update Federation Rule endpoint is an optional map of strings, or null. It is meant to replace the CEL expressions, in the form `{name: expr}`, that extract named values from claims, and sending null clears them. The parameter is not yet supported: any non-empty value is rejected with 400.

```json
{
  "attributes": null
}
```